Reaching a private Model Context Protocol (MCP) server from claude.ai takes a different setup than reaching it from a Claude Platform workspace. The research-preview tunnel on Claude Platform serves the workspace, for Claude Managed Agents and the Messages API. For claude.ai you create a separate MCP tunnel in Claude Enterprise, and you plan around network requirements and a security model specific to that tunnel.